**Getting a newer CLI into a hosted agent**

To move a Claude Agent SDK deployment to a newer bundled `claude` CLI, upgrade the SDK package itself, in TypeScript or in Python. Read that SDK's changelog first, every time, because even a patch release may carry breaking changes. The upgrade path runs through the package because the bundled Claude Code binary is pinned to the SDK package version.